Keeping long-lived secrets off developer machines is done, for Claude Code, by giving each developer a short-lived session instead. The session comes from a service that works as an OpenID Connect (OIDC) relying party against the organization's identity provider, whether Okta, Microsoft Entra ID, Google Workspace, or any other standards-compliant OIDC provider. Anthropic ships that service as the Claude apps gateway.